A data engineer at a public library wants a database table that records details of the Claude models in use. Some rows will be filled by a Python job and others from raw JSON responses, and she worries about needing two column mappings.

One mapping covers both. A model object from the Claude Models API carries `id`, `display_name`, `max_input_tokens`, `max_tokens` and `capabilities`, and those names are identical as Python SDK attributes and as keys in the raw JSON.

```python
m = client.models.retrieve("claude-opus-4-8")
m.id                 # "claude-opus-4-8"
m.display_name       # "Claude Opus 4.8"
m.max_input_tokens   # context window
m.max_tokens         # max output tokens
m.capabilities       # typed object, or None
```

Only the access style differs. The Python SDK object uses dot notation, and bracket access on it raises `TypeError`.